**Q: How do I expose read-only data from an MCP server? Some of it is one fixed thing, and some of it depends on an input value.**

Define resources. In the Model Context Protocol (MCP), resources are the primitive for exposing read-only data, and they come in two kinds that match your two cases. A direct resource has a static URI, meaning a fixed identifier, which suits the data that is one fixed thing. A templated resource takes parameters, which suits the data that depends on an input value. Both kinds are read-only, so an operation such as editing a document belongs in a tool rather than a resource.